A new connector looks useful on paper, but the site reliability engineer assigned to it has never seen it run and does not want its first run to touch the company's main code. The connector is an MCP server, an integration built on the Model Context Protocol that adds context and functionality to Claude Code. Anthropic's guide "Scaling agentic coding across your organization" recommends integration sandboxing, which means testing new MCP servers in isolated environments before production deployment. During the test, a team monitors data flow, API calls, and security behavior. The purpose, as the guide states it, is to identify potential risks before they impact the main codebase. The engineer therefore installs the server in an isolated environment first and watches those three things before any move to production.